**What the dispatcher does on Kubernetes**

The dispatcher starts sandboxes when self-hosted Claude Managed Agents runs on Kubernetes. It also deletes a session's sandbox, minutes after that session ends, and from then on the lookup used to stop the sandbox finds nothing. The pod can linger as `Terminating`. Its code can keep running for up to 6 minutes when the node is `Ready`. When the node isn't `Ready`, there is no time limit.